Searching claude.ai for a separate place to generate an "Analytics API key" has taken a game-localization developer most of the morning. A teammate's note also mentions a "Compliance Access Key," and he assumes these are two more credential types with their own setup screens.

Both names describe an Enterprise Admin API key, the credential that programs use to manage and report on a Claude Enterprise organization. The label follows from what the key holds. With only the `read:analytics` scope, it is called an Analytics API key. With only Compliance API scopes, it is called a Compliance Access Key. He gets either one through the ordinary steps on the claude.ai API settings page, choosing the matching scopes at creation. The prerequisites still apply: access to the Claude Enterprise Analytics API for `read:analytics`, and an enabled Compliance API for Compliance API scopes.